`client.beta.agents.retrieve` and `client.beta.sessions.list`, used together in the Python SDK, check a pause on a self-hosted Claude Managed Agents server. The first returns the agent, whose status you read through `to_dict()`. The second lists its sessions:

```python
client = Anthropic()

agent = client.beta.agents.retrieve("agent_local_011CYm1BLqPXpQRk5khsSXrs")
print(agent.to_dict().get("status"))

for session in client.beta.sessions.list(agent_id=agent.id, include_archived=True):
    print(session.id, session.environment_id, session.status)
```

Rerun the script until the agent's `status.type` is `paused`. It reads session status safely even though that field is an object during a pause. Only an administrator gets the complete list of sessions.